Deny Connector Request is the endpoint in the Claude platform's beta Connector Requests API that rejects the organization's Connector Request for one directory connector. Every member waiting on that connector is denied. If the call is made with `block`, it goes further and blocks the connector as well, so members can no longer ask for it.

```
POST /v1/organizations/connector_requests/{directory_connector_id}/deny
```